**Q: Which charts go in the investment thesis part of the initiating-coverage template, and what chart types?**

The Equity Research Initiation Report Template in Anthropic's anthropics/financial-services repository embeds three charts among the thesis pillars, its titled investment arguments. The TAM Growth Chart is a stacked area chart showing market size evolution and the company's opportunity, and it follows the first pillar. The Competitive Positioning Matrix is a 2×2 chart showing the company vs. competitors on key dimensions, placed after the second pillar. The Margin Expansion Pathway, which closes the thesis, shows the path to margin improvement and may be drawn as either a waterfall chart or a line chart.